# Admin handbook: three Claude Tag stops that users can't clear alone

Most interruptions in Claude Tag, the way Claude works in Slack channels and DMs, clear with a wait or a mention. Three reach the admin. Here that means the person who manages the organization's Claude account at claude.ai, who is often not the Slack administrator.

## Missing usage credits

Users report this message:

> This request needs usage credits that aren't available and I couldn't finish this turn. Enable or purchase usage credits in claude.ai, then mention me to retry.

The organization's usage credit balance is too low for the request. The turn stopped, but the session, which is the run of work behind the thread, still exists. Enable or purchase usage credits in claude.ai for the organization. Then tell the user that it's done, because new credits don't set the stopped work going again. A mention of Claude in the same thread starts the retry, which carries on with that thread's conversation and context.

## A repository that never clones

"Claude couldn't clone a repository for this session" appears when the clone fails at session start. Ask how often it has happened. A single failure is transient, with a GitHub rate limit as one possible cause, and the user should wait a few minutes and mention Claude in that thread. When the same repository fails on every attempt, the usual causes are that it isn't granted for the channel or that the connection it depends on needs reconnecting.

## Rate limits everywhere

"I hit API rate limits" becomes an admin matter when it recurs constantly across channels. That pattern shows sustained traffic above the organization's rate limits. You can stagger heavy use or ask your account team about limits.